**Q: In what sequence should a hand-rolled streaming tool loop look at Claude's stop reason before executing anything?**

For a manual loop in the Anthropic Python SDK (no tool runner), the sequence is: continue on `pause_turn`, raise on `schema_enforcement_failed`, break on `end_turn`, `refusal` or a response with no `tool_use` blocks, raise on `max_tokens`, then raise on any remaining value other than `tool_use`. Inside `while True`, after `response = stream.get_final_message()`:

```python
if response.stop_reason == "pause_turn":
    messages.append({"role": "assistant", "content": response.content})
    continue
if response.stop_reason == "schema_enforcement_failed":
    raise RuntimeError("output never matched the schema")
tool_uses = [b for b in response.content if b.type == "tool_use"]
if response.stop_reason in ("end_turn", "refusal") or not tool_uses:
    break
if response.stop_reason == "max_tokens":
    raise RuntimeError("tool input truncated; retry with a higher max_tokens")
if response.stop_reason != "tool_use":
    raise RuntimeError(f"stopped early: {response.stop_reason}")
```

Tools run only after all five checks pass.